The Pricing page of the Claude Platform documentation, at https://platform.claude.com/docs/en/about-claude/pricing, carries the full price list for Claude models. It includes batch discounts and prompt caching rates. The batch discount applies to Batch API requests, which are 50% off. Prompt caching rates include the price of a cache read, which differs by model; for Claude Opus 4.8 a cache read costs $0.50 per million tokens.